Opus Growth, an ad management plugin in the Claude marketplace, lists finding wasted spend among its functions. According to the listing, it names the Google Ads and Microsoft Advertising search terms, and the campaigns, that spend without sales. It then prepares a pause preview, which shows the proposed pause before any change is applied.